**Claude doesn't answer in a channel shared with another company**

Silence from Claude in a channel your organization shares with another company is expected until an Owner or a Claude Tag admin turns Claude on there. Such a channel is a Slack Connect channel, and once enabled, Claude works in it with limited access. Other boundaries shape where Claude Tag posts as well. A channel in another workspace is out of reach, while other public channels are possible destinations under rules that vary with the place you ask from.